`POST /v1/user_profiles/{user_profile_id}/providers/google/data_controls` sets the encryption keys or buckets for Claude Models on Google Cloud (Google managed) for one user profile. Among Admin API sensitive actions (requests in a Claude Console organization that can change access, weaken protections or move data), it stands apart in two ways. Its path is not under `https://api.anthropic.com/v1/organizations`, where all the others live. Its access token needs the `user:developer` or `workspace:developer` scope instead of `org:admin`.